The head of a hospital innovation office has funded several demonstrations that impressed audiences and never reached a patient. She asks how another academic medical center set its expectations when choosing an AI partner.

Anthropic's case study recounts how Qualified Health's partnership with the University of Texas System began. Dr. Peter McCaffrey was expanding his AI leadership role at the University of Texas Medical Branch (UTMB), and the institution needed a partner that could help it move fast and demonstrate real value, beyond running interesting experiments. "We're not so much interested in, oh, you did something that looks cool on a poster," McCaffrey explained. "At this stage, we need true examples where AI is deployed in practice and it brings value to care because that is our mandate." Cardiologists at UTMB's Sealy Heart and Vascular Institute log into Qualified Health's Claude-powered platform.